The Zoom Video SDK for Linux uses code 0, named Success, for an operation that succeeded. The Zoom plugin's Linux guide lists four authentication errors numbered 1001 to 1004. Auth_Error is 1001 and means authentication failed. Auth_Empty_Token is 1002 and means no token was provided. Auth_Wrong_Token is 1003 and indicates an invalid token. Auth_Expired_Token is 1004 and reports that the token expired.